Reusing a worktree name in Claude Code can fail with `is already checked out` once a project has been copied or moved, so deleting the old worktree directory and trying the same name is not the route in that case. Choose a new name for the worktree, the isolated git checkout your session runs in. Removal followed by a retry under the old name suits only a project that stayed where it was and a directory containing nothing you need. This guidance covers both the `is a leftover worktree` error and the `belongs to a different repository` error.